**Q: Since lowering effort and tightening the format are free, I can ship those on the Claude API without testing and only evaluate fast mode, yes?**

Half of that is right. An output shape (a specified response layout) and a lower effort level (the setting for how many tokens Claude spends) both reduce output tokens without adding cost. They shorten the time spent writing output, the same part of latency that fast mode, the paid `speed` request field, targets.

Free doesn't mean risk-free, though. A shape can cut content the task needs, and lower effort trades some capability for fewer tokens. Both need your eval, the test tasks that check quality, just as much as fast mode does, so run all three through it.